**Screen share, mute state, chat and failed video subscriptions (Zoom Video SDK, Windows)**

Four common tasks in a Windows app on the Zoom Video SDK map to four methods of `IZoomVideoSDKDelegate`. Incoming chat messages are handled in `onChatNewMessageNotify`. A failed video subscription is dealt with in `onVideoCanvasSubscribeFail`. To follow who mutes and unmutes, the app uses `onUserAudioStatusChanged`. Subscribing to a screen share is done in `onUserShareStatusChanged`.

```cpp
void onChatNewMessageNotify(IZoomVideoSDKChatHelper* helper,
                            IZoomVideoSDKChatMessage* messageItem) override {
    // Called when new chat message received
}

void onVideoCanvasSubscribeFail(ZoomVideoSDKSubscribeFailReason reason,
                                IZoomVideoSDKUser* user, void* handle) override {
    // Called when video subscription fails
}

void onUserAudioStatusChanged(IZoomVideoSDKAudioHelper* helper,
                              IVideoSDKVector<IZoomVideoSDKUser*>* userList) override {
    // Called when audio status changes (mute/unmute)
}

void onUserShareStatusChanged(IZoomVideoSDKShareHelper* helper,
                              IZoomVideoSDKUser* user,
                              IZoomVideoSDKShareAction* shareAction) override {
    // Called when share status changes - use shareAction to subscribe
}
```